Writing a change checklist, a developer at an architecture studio lists which workspace actions start a permanent log of Anthropic staff access. The studio's internal specification-search tool runs on Claude Platform on AWS, with a prototype on Claude Platform.

The log is Access Transparency, which turns on one workspace at a time and can't be turned off. The triggers differ by platform:

- **Claude Platform on AWS:** turning on Enterprise Frontier Safeguards (EFS, in beta) for the workspace, or attaching a customer-managed key to it.
- **Claude Platform or Claude Models on Google Cloud (Anthropic managed):** those two actions, plus turning off Anthropic Human Review for the workspace.

A company that offers EFS to its customers follows different Access Transparency rules on any of these platforms, but only in the organization that carries its customers' traffic.